**`Ubuntu's AppArmor restriction on user namespaces stops bubblewrap here`**

`Ubuntu's AppArmor restriction on user namespaces stops bubblewrap here` is a Claude Code message about Bash sandboxing on Ubuntu. It names both parts of the conflict: bubblewrap, which runs the Bash sandbox, and the AppArmor restriction that Ubuntu places on user namespaces. When the message appears, that restriction is what prevents bubblewrap from running the sandbox.